An addition that fixes one or two eval cases will not shift a Claude-powered app's score enough to measure alone, so giving it a round of its own in the hill-climbing loop yields no usable reading. When many such additions target independent dimensions, and the goal is to cover those dimensions and not to attribute the effect to any one change, they can be bundled into one round despite the one-change-per-round rule. That bundled round is the breadth pass.